**Q: I want Claude Code to ping me only when it's stuck waiting for me to approve something. Possible?**

Yes. Set the matcher on your `Notification` hook (a shell command Claude Code runs when it raises a notification) to `permission_prompt`. That type fires when Claude needs your approval for a tool use or for a sandboxed command's network request, and the prompt has been waiting about six seconds.

```json
"matcher": "permission_prompt"
```

Two caveats apply. Claude Code times this notification one way in a terminal and another way in hosts that answer permission requests through the Agent SDK, such as Claude Desktop and the VS Code extension. Also, in terminal sessions, the network-request case works only on Claude Code v2.1.246 or later.